# Browser Support in the Zoom Meeting SDK for Web

Features of the Zoom Meeting SDK for Web do not reach every browser equally. The zoom-meeting-sdk-web skill in the partner-built Zoom plugin (anthropics/knowledge-work-plugins) records support across six platforms: Chrome, Firefox, Safari, Edge, iOS and Android.

**Video at 720p.** Receiving 720p video works on all six platforms without a listed condition. Sending 720p also works on all six, but in every case it depends on SharedArrayBuffer, a browser capability that the skill enables with two HTTP headers:

```
Cross-Origin-Opener-Policy: same-origin
Cross-Origin-Embedder-Policy: require-corp
```

**Gallery view.** This feature is available on all six platforms too. Safari carries a condition: version 17+ on macOS Sonoma.

**Sending a screen share.** Chrome, Firefox and Edge can send one, and so can Safari from version 17. Neither iOS nor Android can. For Client View, the SDK's full-page mode, the skill specifies Safari 17+ together with macOS 14+.

**Virtual background.** Support is narrowest here. The matrix marks Chrome, Firefox and Edge as supported, and Safari, iOS and Android as unsupported. The skill's troubleshooting table is stricter than its matrix on this feature: when a virtual background is not working, it says the feature requires SharedArrayBuffer plus Chrome or Edge, and it does not mention Firefox.

Read by platform, the matrix shows iOS and Android with the same two gaps, virtual background and outgoing screen share. Safari lacks virtual background entirely and reaches screen sharing and gallery view only under version conditions. Chrome, Firefox and Edge are marked as supporting all five features, subject to SharedArrayBuffer for sending 720p.